**Q: I'm new to workload identity federation on the Claude API and my notes have two IDs, one starting with `fdrl_` and one with `svac_`. Which one belongs in the URL when I edit a rule?**

Use the `fdrl_` one. In the example response for the beta Update Federation Rule endpoint, the federation rule's `id` carries that prefix, as in `fdrl_01SDCCSbTxrXDpWc1phhtcfK`. The `svac_` value in that same response identifies the service account that the rule targets. The rule's ID fills the `federation_rule_id` path parameter:

```bash
curl https://api.anthropic.com/v1/organizations/federation_rules/fdrl_01SDCCSbTxrXDpWc1phhtcfK \
    -H 'Content-Type: application/json' \
    -H 'anthropic-version: 2026-10-21' \
    -H "Authorization: Bearer $OAUTH_ACCESS_TOKEN" \
    -d '{"description": "Deploy pipeline"}'
```

Here `$OAUTH_ACCESS_TOKEN` must be an OAuth access token with the `org:admin` scope, because Admin API keys are not accepted.